Validation rules, dropdowns and conditional formatting are the building blocks that one Claude marketplace skill uses to design trackers in Google Sheets. Automations.app provides it as one of the 12 skills described for its plugin Google Sheets Skills - Automations.app. The identifier of this tracker-design skill is `google-sheets-data-validation`.